**Where `is_virtual` appears: channels and workspaces**

`is_virtual` shows up in the `updated_fields` of Claude Tag's `ccr_agent_updated` Activity Feed event when nobody had stored a setting or attached a Bundle before your API request. It appears for a Slack channel that had no settings at setup, for example one set up by Claude's first use, by a person adding Claude, or by the API. It also appears for a workspace in which Claude was never used, unless connecting its Enterprise Grid set it up. The Claude Tag API is a beta limited to Claude Enterprise organizations.